**Support reply: routing four services through custom networking without losing logs**

Hello,

You described Go, Java, PHP and Ruby services that call the Messages API through the Anthropic SDKs, some on Amazon Bedrock and some on Microsoft Foundry. Each one registers a logging middleware, meaning a function that runs before a request leaves and after its response returns. You asked how to control the network layer and whether logging survives the change.

For three of the services, hand the SDK your own HTTP client at the moment you construct the Anthropic client. Go takes it through `option.WithHTTPClient()`. Java sets it with `ClientOptions.builder().httpClient()`. PHP passes it as `requestOptions: ['transporter' => $httpClient]`.

The Ruby service needs another approach, since the Ruby SDK is the one exception to swapping the HTTP client at creation. Its constructor, `Anthropic::Client.new`, accepts a `proxy` option, and that is the setting to use there.

Your logs will continue in the services that get a custom HTTP client. The SDK runs the "before" portion of every middleware first and delivers the request to the HTTP client afterward, whichever client that is. Any change that a middleware makes to the outgoing request is therefore already in place when your client receives it.

Your platforms are also covered. Middleware on the Messages API has the status Available, with all models, on Amazon Bedrock, Amazon Bedrock (bedrock-runtime) and Microsoft Foundry. The same status holds on the Claude API, Claude Platform on AWS, and both the Anthropic-managed and Google-managed forms of Claude Models on Google Cloud, should a service move later.

Regards,
Developer support